About a month at most after signing in, a developer in an Enterprise Admin Console organization can expect Claude Code to report that the organization sign-in has ended. Renewal takes one step or two. The second step exists only where the organization has a gateway, proxy, or cloud sign-in, and it means redoing `/login` or `claude auth login --organization-gateway`, whichever the developer used before. The first step, needed by everyone, is this command:

```text
claude auth login
```